A run in auto mode that throws and finishes with `is_error: true` may have included an action that auto mode was unable to check. The Claude Agent SDK for TypeScript began ending such runs this way in release 0.3.337. The affected actions can be identified by `auto_mode_unchecked` in their `permission_denials` entries, new in the same version. An app that does not want the error sets this variable:

```sh
CLAUDE_CODE_DISABLE_UNCHECKED_ACTIONS_ERROR=1
```